**Worked example: reviewing an insurer's spec.md**

Claude Academy's AI-native SDLC playbook illustrates its requirements and design play with an insurer that wants customers to see claim status in its portal. Claude read intent.md, the approved statement of the request, and wrote spec.md with the organization's policy skills applied. An excerpt:

```markdown
# Spec: claims status self-service
From: intent.md (J. Ortiz, claims operations). Status: ready for product owner review.
Skills applied: secure-api-review, brand-voice, portal-ux.

## Requirements
- R1. A signed-in customer sees status, next step and expected date for each open claim.
- R2. Status is one of four states: received, in review, approved, paid.

## Open questions from the intent
- Do third-party loss adjusters need access too? Not answered. Carried forward as concern 1.
```

The header names the originating intent.md, the status and the skills applied. The full file has five sections: Requirements, Design, how each constraint in the intent is met, open questions from the intent, and areas of concern, each concern with an owner. Numbering the requirements R1, R2 and onward lets the plan and the review cite them.

The product owner's review applies two tests. The first is whether the spec solves the stated problem, and R1 addresses the insurer's request directly. The second is whether the intent's open questions are answered or carried forward. The loss adjuster question has no answer, yet it passes because it continues as concern 1, owned by security.

Concern 2 is a clash between skills. The portal-ux skill says every status shows a date, and the brand-voice skill says never to state a payment date as a commitment. In this example Claude wrote "I cannot satisfy both as written", proposed the label "Estimated date" and named compliance as the owner.